During a rebrand, a survey-analysis company swaps the service account that its app runs under for a freshly named one. From then on, renewing Claude credentials fails for every client with `unauthorized_client`. The developer lets the scheduler keep retrying, expecting the error to pass.

It won't. The app uses Linked billing, part of Claude Platform OAuth, which is a Beta Service. Its operator service account is the account that manages the app's user profiles and by default can bill linked customers. Once that account is changed or archived, every refresh of a working customer token gets `unauthorized_client`, and sending the refresh again can't help.

This differs from the usual meaning of that error. Normally `error_description` points to something fixable, such as a missing default workspace or `offline_access` no longer on the app, and the refresh can be resent after the fix.